An orchard cooperative runs five small tools that call Claude: a Ruby ordering bot, a Java stock reconciler, a C# label printer, a Python forecast script, and a shell job. The team lead is splitting the upgrade to API version `2026-10-21` into tickets. She wants to know who must deal with the types that offer exactly one choice.

The change is called "one-value enums are constants". Earlier SDK versions gave each required field with a single possible value its own enum type, holding one member. Those fields are constants now, and the enum types have been removed.

It affects the C#, Go, Java, PHP, and Ruby SDKs, plus one flag of the `ant` CLI. The Ruby, Java, and C# owners get tickets, and the shell job's owner should look at that flag. The Python SDK is not on the list. The JSON that each SDK sends and reads stays the same.